# Design note: why the challenge and `scopes_supported` can differ in MCP

A Model Context Protocol (MCP) client on an HTTP transport can learn about scopes, the named permissions it requests, from two places under MCP authorization version 2026-07-28. One is the `scopes_supported` field of the server's Protected Resource Metadata document. The other is the challenge, meaning the `scope` parameter in the server's `WWW-Authenticate` header.

Least privilege applies on both sides. Clients SHOULD request only the scopes that their intended operations need. To make that practical, servers SHOULD send `scope` in `WWW-Authenticate`, as RFC 6750 Section 3 defines it, indicating what access to the resource requires. The client gets immediate guidance during authorization and is kept from requesting excessive permissions.

The two lists are not tied together. A challenge MAY take any of four shapes relative to `scopes_supported`:

- the same set,
- a subset,
- a superset,
- an alternative collection that is neither a strict subset nor a superset.

A client MUST NOT assume any one of these relationships. Logic that rejects a challenged scope for being absent from `scopes_supported` relies on exactly such an assumption.

The rule for servers is correspondingly loose. A server SHOULD aim to be consistent in how it constructs scope sets, but it has no obligation to expose every dynamically issued scope in `scopes_supported`. A scope can therefore appear in a challenge from a conforming server without ever appearing in the metadata.